**Q: Will I be maintaining my own run-the-tool, send-the-result loop forever, or does Claude Platform have something that takes it over?**

The tool runner can take it over. It is an SDK abstraction that can replace a hand-written agentic loop, meaning the code that keeps running tools and feeding their results back to Claude. Anthropic's "Build a tool-using agent" tutorial covers both approaches in order: across five concentric rings you build a calendar-management agent, write the loop by hand, and then replace it with the tool runner. Each ring is a complete program that adds exactly one concept to the ring before it. Any ring can be copied into a fresh file and run without code from the earlier ones, so you can go straight to the one you need.